Every quarter, a small company's finance manager has the investor update checked against sales and survey files. Last time the process worked well, but it existed only in a chat, and she now keeps a page of notes to try to recreate it.

With a dynamic workflow in Claude Code (CLI v2.1.154 or later), the process itself is something she can keep. Claude writes a JavaScript orchestration script, which is the code that spawns the subagents and connects their results, and that script is a file. She can read it to see how the checking is organized, edit it when a step needs to change, save it, and re-run it next quarter.

Orchestration worth keeping is one of the cases in which a workflow justifies its cost. Each run spawns many subagents and uses substantially more tokens than a single-agent session.